`track` is the single event handler in the Claude Managed Agents (beta) TypeScript reference custom tool loop. It receives both the listed history of a session and the live stream, and it returns early for an event that has no `id` or whose ID is already in the `seen` set. That check matters because the loop opens the stream before it lists history, which prevents a gap but lets the two overlap.

```typescript
const sessions = client.withOptions({ maxRetries: 10 }).beta.sessions;
const seen = new Set<string>();

function track(event: Anthropic.Beta.Sessions.BetaManagedAgentsStreamSessionEvents) {
  if (!("id" in event) || seen.has(event.id)) return;
  // ...
}
```